# Worked Example: Should the Dinner Move Indoors?

This example follows one tool-using exchange with Claude Sonnet 5.5 and adaptive thinking, written for the Anthropic Python SDK. Its purpose is to watch the model's step-by-step reasoning: why it selects a tool, and what it makes of the result before giving a final answer.

**The tool.** Claude learns about the function from an entry in the request's `tools` list, made of a `name`, a `description` and an `input_schema`:

```python
{
    "name": "weather",
    "description": "Get current weather information for a location.",
    "input_schema": {
        "type": "object",
        "properties": {"location": {"type": "string"}},
        "required": ["location"],
    },
}
```

**The prompt.** A bare "what's the weather in Paris?" is a poor choice here, since Claude Sonnet 5.5 usually answers it by calling the tool with no thinking. The example gives the model something to decide: "I'm hosting an outdoor dinner in Paris this evening and deciding whether to move it indoors. Work out what you need to check, use the tool, then give me a recommendation with your reasoning." Because the decision rests on the tool result, the model reasons first.

**The implementation.** The mock data is keyed by plain city names, while Claude Sonnet 5.5 may supply "Paris, FR". One line reduces the argument to the city:

```python
def weather(location):
    location = location.split(",")[0].strip()
    weather_data = {"Paris": {"temperature": 65, "condition": "Rainy"}}
    return weather_data.get(location, {"error": f"No weather data available for {location}"})
```

**Where thinking can appear.** Claude Sonnet 5.5 may think ahead of its first tool request. In workflows with several calls, it may also think between them after reading each result. That behavior is known as interleaved thinking, and the request needs no beta header to get it.